**Changing permission mode mid-session**

You can change how much Claude does without asking while a Claude Code CLI session is underway, using one key combination. Starting from auto mode, one press lands on Manual mode (`default`), the next on `acceptEdits`, and another on `plan` where that mode is available. If `plan` never comes up, the session may be one where `/plan` opens a sidebar, since those leave it out of the cycle. The shortcut is `Shift+Tab`.